Automatic context compaction in the Claude Agent Python SDK (`compaction_control`) clears the conversation history at a token threshold and resumes with only a model-written summary. Summaries inherently lose information: in a support ticket workflow, ticket IDs and outcomes are retained, while full knowledge base article text and detailed classification reasoning are lost. The November 24, 2025 Claude Cookbook tutorial therefore says to avoid compaction for tasks requiring full audit trails, which need access to all previous details. This covers SDK-based compaction; the tutorial recommends the server-side form for Opus 4.6.